A `*` domain entry in Claude Tag allows all hosts for requests through Agent Proxy, but some addresses are handled differently depending on hosting. In an Anthropic-hosted environment, private and internal network addresses and cloud metadata endpoints remain blocked. A self-hosted Agent Proxy refuses session requests to link-local addresses and known cloud metadata addresses, yet it does connect to private address ranges. Check which hosts sessions reach through a self-hosted proxy before adding `*` for them.